# Configuration review: holding features off in Claude Desktop v18.57950.1

An administrator of a third-party (3P) deployment wanted nothing new to switch on with Claude Desktop v18.57950.1 (2026-12-08) and proposed these values.

| Key | Proposed value |
|---|---|
| `liveArtifactsEnabled` | unset |
| `projectCoordinatorEnabled` | unset |
| `toolSearchEnabled` | unset |
| `claudeAiImport.enabled` | on |
| `autoUpdaterIdleRestartHours` | unset |
| `coworkTabEnabled`, `chatTabEnabled` | keep Cowork and Chat off |

**`liveArtifactsEnabled`:** Unset means on. To turn off live artifacts, the interactive pages that Claude saves on computers, set `false`. Existing ones then appear only as a saved picture.

**`projectCoordinatorEnabled`:** Correct as proposed. It shipped off by default, and only `true` gives Cowork projects a main chat from which Claude starts simultaneous threads. Main chats from 18.57950.0 stay readable but accept no new messages.

**`toolSearchEnabled`:** Set `false`. Tool search, which loads connector tools only when needed, became the default on most gateways, and requests fail if the gateway refuses its beta value with an error other than 400 or 422.

**`claudeAiImport.enabled`:** With this on, the import prompt began to show by default when Claude finds earlier sessions on the device. Add `claudeAiImport.bannerBehavior` set to `off`.

**`autoUpdaterIdleRestartHours`:** Unset lets a Claude window in front hold back a downloaded update on an idle device until it force-installs. Give a number of hours to limit the hold.

**Tab keys:** These were deprecated along with `chatAdvancedFileAnalysisEnabled`, with reading set to end at 12:00 PM PT on December 17, 2026. Chat and Cowork would both turn on then, or on removal of the settings, unless `desktopHome` is `off`.